A web developer helping his choir with a concert slideshow pastes color codes straight from the choir's website into the generating script, and the resulting file comes out corrupt.

The `pptx` skill in Anthropic's anthropics/skills repository names the cause. In the `pptxgenjs` library, hex colors must never start with `#` and must never have 8 digits:

```js
color: "FF0000"
```

Both `"#FF0000"` and alpha baked into the hex, as in `"00000020"`, corrupt the file. Translucency has its own options, and they differ by target. Fills and images take `transparency: 0-100`, while shadows take `opacity: 0.0-1.0`. The skill warns that each option is silently ignored on the other kind of target, so `opacity` on a fill or `transparency` on a shadow has no effect and gives no warning.